# `disable-model-invocation: true` in Claude Code skills

`disable-model-invocation: true` is a frontmatter setting that removes a Claude Code skill from Claude's context entirely and keeps Claude from invoking it through the Skill tool. By default, Claude can invoke any skill that lacks this setting.

```yaml
disable-model-invocation: true
```

It shouldn't be confused with `user-invocable: false`, which restricts the other party: the user can't invoke the skill, but Claude still can.